**Q: My research agent writes nice summaries, but I can't check where any of it came from. How do I get links I can verify? I'm on the Python Claude Agent SDK.**

Write the citation rules into the system prompt and pass it through the `system_prompt` option of `ClaudeAgentOptions`. The Claude Cookbook's research agent sets three rules: every finding comes with source URLs, each citation is a markdown link, and all of them are gathered under a "Sources:" heading at the end.

```python
from claude_agent_sdk import ClaudeAgentOptions

RESEARCH_SYSTEM_PROMPT = """You are a research agent specialized in AI.
When providing research findings:
- Always include source URLs as citations
- Format citations as markdown links: [Source Title](URL)
- Group sources in a "Sources:" section at the end of your response"""

options = ClaudeAgentOptions(
    system_prompt=RESEARCH_SYSTEM_PROMPT,
    allowed_tools=["WebSearch"],
)
```